**Decision guide: is the Anthropic Rust SDK a fit for your project?**

The Rust SDK is Anthropic's client library for calling the Claude API from Rust. It launched in public beta on December 16, 2026. Four questions settle most adoption decisions.

**Does it have the features you need?** It offers typed requests and responses, streaming, structured outputs, retries, pagination, and OpenTelemetry tracing.

**Does it accept your credentials?** Three methods are supported: an API key, Workload Identity Federation, or an `ant` CLI profile. A developer who already has an `ant` profile can authenticate with it.

**Does it reach your platform?** Besides the Claude API, the SDK works with Amazon Bedrock, Claude Platform on AWS, Claude Models on Google Cloud (both Anthropic managed and Google managed), and Microsoft Foundry.

**Can you absorb breaking changes?** Until version 1.0, a minor release can include them. Treat a minor upgrade as something to test before it ships.

If all four answers work, add the `anthropic` crate from crates.io with `cargo add anthropic`.

Authenticating your service is a separate matter from signing in your end users. When the need is for people to sign up or sign in with their Claude account from your connector, app, or website, the feature to use is signing in with Claude, which launched in beta the same day. You create the sign-in app in the Claude Console with no access request, try it with as many as 10 test users, and then publish it for review.